**`disableAutoUpdates`, `disableNonessentialTelemetry` and `userPluginMarketplacesEnabled`: plugin updates**

`disableAutoUpdates`, `disableNonessentialTelemetry` and `userPluginMarketplacesEnabled` each gained an extra effect in Claude Desktop v7.37095.0 (2026-11-24). In that release, local Code sessions began updating plugins automatically from marketplaces that have auto-update on in Claude Code. Any one of the three keys also stops those updates: either of the first two when it is `true`, and the third when it is `false`. The exception is where Claude Code's own settings allow the updates.